**We reach Amazon Bedrock through a VPC endpoint. How do I point Claude Desktop on 3P at it, and is the bare hostname enough?**

Set `inferenceBedrockBaseUrl`, a string key shown as "Bedrock base URL" and available since version 1.2581.0. It exists for VPC endpoints and gateway proxies.

Enter more than the hostname: start with `https://`, add the host, and include any path that the host needs. Amazon's Bedrock Mantle hosts need the path `/anthropic`.

If a bootstrap server delivers the URL, it must by default share the origin of `bootstrapUrl` and can need user approval. Neither condition applies to a value set in an MDM profile, the local configuration file or the Enterprise Admin Console.